**Q: I assumed we'd have to ask Anthropic to switch on the Compliance API for our Claude for Government org. I'm also nervous about handing a key to our log collector. If it leaks, could someone edit roles or remove users?**

Neither worry applies. The Compliance API, the HTTP endpoint that serves audit events such as sign-ins and role changes, is available to every Claude for Government organization by default, so there is nothing to request before you create a key.

As for a leak, the API is read-only. Someone holding a compromised Compliance API key cannot change anything in your organization, including roles and seat assignments. The key does still grant read access to the audit events it covers, and you can revoke it on the page where it was created.